When several company tools return results for one query, the same information can show up more than once and the result set can be large. Producing a coherent answer involves removing cross-source duplicates, summarizing big sets, attributing where each piece came from, and scoring confidence by freshness and authority. Within Enterprise Search, a plugin in Anthropic's knowledge-work-plugins repository, that work falls to the Knowledge Synthesis skill.